Noor's PHP front end shows a live preview of what an agent is writing. She had written her own buffer to join streamed fragments into readable text, and it was the most fragile file in the project.

The Anthropic PHP SDK includes a helper for this job. Version 0.37.0, released on 2026-07-16, added a session delta accumulator for `agent.message` previews. It accumulates a session's deltas, the incremental pieces of a message, for use in a preview. Upgrading to 0.37.0 or later lets her use the helper in place of the buffer.

That upgrade brings two more items. Version 0.37.0 also added support for MCP (Model Context Protocol) Tunnels. The release before it, 0.36.0 (2026-07-02), added the `agent-memory-2026-07-22` beta header, whose embedded date is later than the release date.